Halfway through a weekend project, Sven realizes that his agent rescans the disk each time the model asks for a set of instructions by name. He wants to know the smallest amount he can remember from the startup scan.

In a client that supports Agent Skills, each skill record needs at minimum three fields. The `name` and `description` both come from the YAML frontmatter of the skill's `SKILL.md` file. The third, `location`, is the absolute path to that file, such as `/home/user/.agents/skills/pdf-processing/SKILL.md`.

These records belong in an in-memory map keyed by `name`, which gives fast lookup during activation, the moment when a skill's full instructions are loaded. Sven builds the map at session startup. When `pdf-processing` is requested, one lookup returns its record. Storing the markdown body in the record as well is optional.